**Keeping fast mode through a model change**

Fast mode doesn't carry over by itself when a Claude Managed Agents (beta) agent moves to a different model. The update replaces the agent's entire `model` value, and an agent whose update says nothing about speed ends up at standard speed. To stay in fast mode, which is billed at premium prices, confirm that the new model supports it, since an unsupported setting is rejected with a 400 error. Then add `"speed": "fast"` to the `model` object next to the new model's `id` and any effort level or inference geo pin you're keeping.